**When I force a tool on Claude Opus 5, it jumps right to the call without a word. Am I getting worse results because it never talks the problem through?**

Anthropic's testing suggests that the missing explanation doesn't reduce performance. What you see is expected: when `tool_choice` is type `tool` or `any` on a model that accepts forced tool use, such as Claude Opus 5, the Claude API response starts with the `tool_use` block. Claude writes no explanation ahead of it, and asking for one in your prompt doesn't change that. Thinking is skipped as well, which means no `thinking` block appears.

If you want Claude to think or explain before calling a tool, set `tool_choice` to `auto` and request the tool in a `user` message. The call is then not guaranteed, so check for a `tool_use` block.